**Q: I'm not very technical. If I used Pressmaster, what steps would I actually go through?**

The Pressmaster workflow has four steps and is deliberately simple. A user completes a short interview, reviews the drafts, approves them, then schedules them. Pressmaster is a platform that uses Claude to turn the thinking of founders and executives into thought leadership content, so the interview supplies the ideas and the system does the drafting. Anthropic's case study describes the interview session as 10 minutes long. It gives the example of a user on the technology side of wealth management who logs in once a week, completes a short session, and has content across his channels within minutes.